A `TypeError` is what you get if you hand the Anthropic Python SDK an HTTP client built with the `httpx` package. The reason is that the SDK's requests to the Claude API travel over `httpx2`, a separate package that forks `httpx` and keeps a compatible API. To change how the HTTP layer behaves, including proxies and transports, build an `httpx2` client and supply it to the SDK as `http_client`.